**Can an integration tag a private claude.ai project?**

Private claude.ai projects can have their project tags read and set by your organization's own systems. A job that assigns cost codes in Claude Enterprise therefore isn't confined to the reach that a person has. The credential that allows this is an Enterprise Admin API key, used with the beta project tag endpoints: `read:project_tags` covers `GET` requests and `write:project_tags` covers `POST` requests.